Getting the full-page Zoom Client View onto a web page from the CDN takes six script tags for version 3.1.6. Under `https://source.zoom.us/3.1.6/lib/vendor/` are `react.min.js`, `react-dom.min.js`, `redux.min.js`, `redux-thunk.min.js` and `lodash.min.js`, loaded in that order. The Meeting SDK itself is loaded last:

```html
<script src="https://source.zoom.us/3.1.6/zoom-meeting-3.1.6.min.js"></script>
```

This loading order is the one used by the quick start in `build-zoom-meeting-sdk-app`, the Meeting SDK skill of the Zoom plugin in Anthropic's knowledge-work-plugins repository.